Reporting season leaves Daniel with twelve retail stocks to write up in two weeks. He also owes his director a first full report on a newly covered company, and he tracks upcoming stock-moving events in a spreadsheet that keeps going stale.

For this work, Cowork offers the equity research plugin from Anthropic's financial services set. It writes earnings updates and initiating coverage reports, tracks catalysts, and screens for new ideas. Those four capabilities match his quarterly notes, his first report, his event spreadsheet, and his hunt for the next name to cover. The plugin is an add-on, so Daniel installs the financial analysis core plugin first and equity research second, both from the marketplace at `https://github.com/anthropics/financial-services`. The output is AI-generated financial analysis, which a qualified professional should always review before it is used in decision-making.